# Review questions: Claude Tag sessions in Slack

**1. What are the five steps of a Claude Tag session?**
The session starts, a sandbox builds for the thread, the working loop runs with the channel's access while Claude edits its checklist in place, the result lands in the thread, and a quiet period follows. The result can be an answer, a doc, a chart or a pull request, and the loop is the same in every channel.

**2. What can trigger the first step?**
Either someone tags `@Claude` with a task that needs a working session, or a scheduled routine runs.

**3. Does a scheduled task get different access from one a person starts?**
No, the same channel access applies to both. Besides running on a schedule, a task can follow a pull request and act when it changes, or continue across many turns in one thread.

**4. Which session handles an @-mention at a channel's top level?**
The channel's own session handles it. A channel where Claude works outside threads carries one such session, distinct from each thread's. It reads top-level messages, so context carries from one top-level ask to the next. For tasks needing investigation, tools or a longer exchange, it starts a dedicated session in a thread under the message.

**5. What does `!restart` do at a channel's top level?**
It replaces the channel's session.

**6. What can a session do when nothing is connected?**
It reads its thread and the channel's history, including pinned items, searches the workspace's content, and writes and runs code in the sandbox. That is enough to turn a long thread into a doc or a posted CSV into a chart.